# Decision guide: picking a homepage hostname for a Sign in with Claude app

The hostname is the host part of your homepage address, such as `www.example.com`. For an OAuth app that uses Sign in with Claude (in beta), it is expensive to change after launch, so test each candidate with these questions before you publish.

**Is it on your own domain?** A hosting service's shared domain doesn't qualify. Reject that candidate.

**Can you edit the domain's DNS records?** Publishing can ask for a DNS record that proves you control the domain. You need that access unless your organization has already proven the domain.

**Does it contain or imitate `claude` or `anthropic`?** Pick something else. On a live app, a hostname such as `claude-notes.example.com` restricts sign-in to test users, the people listed on the app's **Settings** tab.

**Will you keep it exactly as written?** Decide now between `example.com`, `www.example.com` and `app.example.com`. Once the app is live, adding, removing or changing the hostname leaves only test users able to sign in until Anthropic approves the change. A switch of `www.` or another subdomain counts, and restoring the old value doesn't lift the limit.

**When the candidate passes,** enter it in the Claude Console, either on the **Appearance** tab or in the **Prove your domain** step of the checklist on the app's page. That step also gives you the record early, which matters because a DNS change can take up to 48 hours to take effect.

Settle two other items at the same time. Register every redirect URI that you need, because later changes can start a review and limit sign-in, and a URI added later must be on a proven domain. If the app is a confidential client (one with a back end), set up its client authentication.